An investor relations manager reads a preview that attributes a sales forecast to a chief executive and wants proof those words were said. Under the S&P Global plugin's earnings-preview-single skill, any claim drawn from an earnings call transcript, whether a quote, management commentary or guidance, gets an appendix row containing the verbatim excerpt sentence. The row also names the transcript in full and gives the `key_dev_id`, the identifier used to fetch it. The format is:

```
"[verbatim quote]" — [Speaker], [Title]. Source: [Q# FY#### Earnings Call Transcript] (key_dev_id: [ID])
```

The skill's own illustration reads:

```
"We expect comp sales growth of 3-4% in Q4" — CEO John Furner. Source: Q3 FY2026 Earnings Call Transcript (key_dev_id: 12345678)
```

With the speaker, call name and ID in hand, the manager can compare the sentence against the transcript.